**Q: When my model is overloaded, can Claude Code try another one by itself? And would I be stuck on the backup afterward?**

It can, through the `fallbackModel` setting, and you won't be stuck. You list backup models, and Claude Code tries them in order when the primary model is overloaded or unavailable. It switches to the next available backup for the rest of that turn, and your next message tries the primary model first again. There is a cost to know about: a switch means one turn with a cold prompt cache on the fallback model. The setting is unset by default, so you name the backups yourself.